**Q: What sampling ranges should my validator allow for Claude Opus 4.5 and Haiku 4.5?**

That depends on whether the request uses thinking. On Claude API version `2023-06-01`, Claude Opus 4.5, Haiku 4.5, Opus 4.6 and Sonnet 4.6 share these rules:

| | `temperature` | `top_p` | `top_k` |
| --- | --- | --- | --- |
| With thinking | Only 1 | 0.95–1 | Not accepted |
| Without thinking | 0–1 | 0–1 | 0 or more |

A value outside the matching row returns a 400 error. For example, `top_p` of 0.9 passes with thinking off and fails with thinking on. Have the validator also reject requests that carry both `temperature` and `top_p`, and reject all three fields on API version `2026-10-21`, which accepts none.